**Making a plugin opt-in**

For an organization-owned Claude Enterprise plugin that only interested members should pick up, you want it installable on request, neither pre-installed nor hidden. In the Plugins API that is the installation setting `available`, carried in the `installation_preference` field. Should you later decide to install it for members, choose `auto_install` if they may remove it or `required` if they may not. To take it out of view, use `not_available`.